Keeping stopped components stopped is a precondition for upgrading self-hosted Claude Managed Agents on Kubernetes. A deployment tool can break that by restarting them, and it can also reverse the changes that you make. Until the whole deployment is running again and the tool's source agrees with what was deployed, Argo CD or any similar tool should have its automated sync switched off.